Fewer reachable hosts mean fewer places where injected instructions can send a sandbox's files. For a Claude Managed Agents (beta) environment with `limited` networking that preinstalls nothing, so `packages` is unspecified, two choices apply this idea. First, put in `allowed_hosts` only the hosts that the agent's work requires. Second, keep the group of public registries and code hosts closed by leaving `allow_package_managers` at `false`. The Python SDK call below omits the flag, which keeps that default:

```python
environment = client.beta.environments.create(
    name="feed-reader",
    config={
        "type": "cloud",
        "networking": {
            "type": "limited",
            "allowed_hosts": ["feeds.example.com"],
        },
    },
)
```